For her wedding-planning app, Sunita has two blanket rules in mind for an agent that tidies seating charts: the built-in tools start switched on, and they share one approval rule. Her draft had room for one of the rules, and she wondered whether the second needed a separate toolset entry.

It does not. In Claude Managed Agents (beta), the built-in tools come from the `agent_toolset_20260401` entry in the agent's `tools` array, and its `default_config` object holds toolset-wide defaults. That object accepts `enabled` and `permission_policy` side by side:

```json
"default_config": { "enabled": true, "permission_policy": { "type": "auto" } }
```

With `auto`, a tool call can pause for approval; when nobody is watching the run, the answer to give is `deny`. Exceptions for single tools, such as `{ "name": "web_fetch", "enabled": false }`, go in the neighboring `configs` array. Sunita sends the definition to `POST /v1/agents` with `anthropic-beta: managed-agents-2026-04-01`.